**Q: I've been assuming I need to file a request to get bumped up a level on the Claude API. Who do I send it to?**

Nobody, in the normal case. The level you mean is your Claude API organization's usage tier, which determines both its rate limit and its monthly spend limit. That tier moves up on its own: as your organization reaches certain thresholds while using the API, it advances automatically through the range from Tier 1 to Tier 4. No upgrade request is part of that progression. You can confirm where your organization currently stands at Settings > Limits. Custom rate limits are a separate matter, and those go through Anthropic's Sales team.